**Finding who asked for a directory connector**

When an organization needs to know which of its members asked for a particular directory connector, the beta Claude API supplies a list in which each request gets its own entry and the newest comes first. The list is reached by adding `requesters` to the path of that connector's Connector Request, and the endpoint is called List Connector Request Requesters:

```
GET /v1/organizations/connector_requests/{directory_connector_id}/requesters
```